The `worker-classification` skill in the employment-legal plugin of Anthropic's claude-for-legal repository includes a warning that Claude presents to non-lawyer users before a final classification recommendation. According to that warning, classifying a worker has legal consequences: misclassification exposes the company to back wages, taxes, benefits, penalties and private-action risk. The same text says that in several states misclassification is strict-liability.